# Which Law Governs: Jurisdiction in Patent Mode and Trade Secret Mode

Jurisdiction changes the analysis in two modes of the infringement-triage skill, part of the ip-legal plugin in Anthropic's claude-for-legal repository. In patent mode the skill draws the lines between national and regional patent systems, and in trade secret mode it draws them between US federal law and the states.

**Patents.** According to the skill, the US claim chart, with its all-elements rule, doctrine of equivalents (DOE), prosecution history estoppel and §284/§289 damages, does not carry over to other systems. It records these differences:

| System | Differences the skill notes |
|---|---|
| Germany | Utility models (Gebrauchsmuster), the Schneidmesser/Kunststoffrohrteil questions for DOE, bifurcated validity/infringement proceedings |
| China | Utility models (shiyong xinxing), CNIPA examination, different claim construction |
| Japan | Utility models, JPO examination, a narrower DOE |
| Europe (unified patent court) | UPC procedure as of 2023 |

When one of these jurisdictions is involved, Claude is directed to disclose that the analysis uses the US claim-charting framework. It can still flag what a US analysis brings up, but calls on infringement and validity need review specific to the jurisdiction. The skill's own illustration is a product made in China and sold in the EU, which needs CNIPA and EP analysis.

**Trade secrets.** For federal purposes the skill applies the Defend Trade Secrets Act, 18 U.S.C. § 1836 et seq. At state level it applies the applicable state UTSA. Where a state is a non-UTSA jurisdiction, the state's common-law test is used, and the skill names New York and Massachusetts among such jurisdictions.

In both modes the result is a triage for attorney review and not a finding of infringement or non-infringement.